Both a TypeScript app and a handful of terminal commands power the listings helper at a second-hand bookshop. The developer keeps his Claude API key in a text file and has written one loader for the app and another wrapper for the terminal.

Neither loader is necessary. The Anthropic SDK and the `ant` CLI, Claude Platform's command-line tool, both read the environment variable `ANTHROPIC_API_KEY` automatically. He sets it to his key, a value that begins with `sk-ant-`:

```bash
export ANTHROPIC_API_KEY="sk-ant-..."
```

The TypeScript client is then created with no arguments:

```typescript
import Anthropic from "@anthropic-ai/sdk";

const client = new Anthropic();
```

An `ant messages create` command run in the same terminal picks up the same key. The `export` line covers only the current shell session, so another terminal window does not have the value. Setting the variable for every new shell, or on Windows, is a separate step.